Anthropic-operated platforms list Claude Opus 4.5 as deprecated and Claude Sonnet 4.5 as retired, and any request to a retired model fails. Partner-operated platforms decide their retirement schedules themselves. Moving to the recommended replacement for either model affects code that uses a prefill, meaning an `assistant` message placed last in `messages` of a Claude Messages API request. Those replacements don't accept one, so the request ends with a `user` message and uses an alternative, such as structured outputs or format instructions in the system prompt.